**Q: We're thinking of adding a second pass where Claude argues against its own analytics answer before it goes out. Has anyone measured whether that pays off?**

Anthropic's Data Science and Data Engineering team measured it for their internal analytics agent and reported the numbers in the June 3, 2026 article "How Anthropic enables self-service data analytics with Claude." They call the step adversarial review: a Claude skill that aggressively challenges all underlying assumptions on a potential final answer. Within their eval set, adversarial review increased accuracy by 6%. The cost was 32% more tokens and 72% higher latency. They also tried swapping the adversarial reviewer to a cheaper model to cut latency, and reported that this lost most of the accuracy wins for no real speedup.